The Fusion MCP server, which links Claude to Autodesk Fusion through the Autodesk Fusion plugin in the Claude marketplace, counts real-time interaction with Fusion among its key features. Commands are sent to an active Fusion session, and the user sees the results immediately in their design workspace.